**Claude Tag custom instructions**

Custom instructions in Claude Tag are standing guidance, such as team conventions or output formats, that Claude reads in every session at a scope. A scope is a Slack channel, a workspace, or the whole organization. Custom instructions outrank channel memory, the facts Claude saves while working in a channel. An Owner can write them for any scope, and a Claude Tag admin for workspace and channel scopes. Channel members can set them for the channel scope from the channel's Configure page.